**The `handle_tool_call` pattern for MCP tool execution**

`handle_tool_call` is a Python pseudo-code function that illustrates how an AI application executes a tool with the Model Context Protocol (MCP). It takes the conversation, the tool's name and its arguments. The function looks up the MCP client (the component connected to one MCP server) that handles the tool, awaits the call, and adds the result's content to the conversation. It is illustrative pseudo-code only.

```python
# Pseudo-code for AI application tool execution
async def handle_tool_call(conversation, tool_name, arguments):
    client = app.find_mcp_client_for_tool(tool_name)
    result = await client.call_tool(tool_name, arguments)
    conversation.add_tool_result(result.content)
```